**How does a hand-written Python browser driver tell Claude which tabs are open?**

Through the state report, which every driver for the browser use tool needs. In the Anthropic Python SDK's beta toolset, define `_browser_state` on your `BetaAbstractBrowserToolset20260801` subclass. It takes a `BetaToolsetCallContext` and returns a `BetaBrowserState` with `tabs` and `state_changes`. Each tab is a `BetaBrowserStateTabEntryParam` with `tab_id`, `title`, `url`, and `active`. Have `__init__` forward toolset options, such as `url_policy`, with `super().__init__(**options)`. Here `backend` is your own browser automation wrapper.

```python
class MyBrowser(BetaAbstractBrowserToolset20260801):
    def __init__(self, backend, **options):
        super().__init__(**options)
        self.backend = backend

    def _browser_state(self, context: BetaToolsetCallContext) -> BetaBrowserState:
        tabs = [
            BetaBrowserStateTabEntryParam(
                tab_id=t.id,
                title=t.title,
                url=t.url,
                active=t.id == self.backend.active,
            )
            for t in self.backend.tabs()
        ]
        return BetaBrowserState(tabs=tabs, state_changes=self.backend.drain_changes())
```